A scheduled run of a Claude Managed Agents deployment may begin slightly later than the timestamp shown for it. The cause is jitter, a small offset that is specific to each schedule and applied to every fire, so the run starts at or shortly after the listed moment. In the Anthropic Terraform provider, those listed moments are the values of `schedule.cron.upcoming_runs_at` on the `anthropic_beta_deployment` resource.